Check where your cluster's Service CIDR falls before pointing Claude Platform MCP tunnel routes (research preview) at in-cluster Services. Certain managed Kubernetes distributions place that range outside the standard private ranges. When that is the case and the entries in `gateway.config.routes` target such Services, the Helm chart's `values.yaml` needs one more setting for upstream IP validation, named `gateway.config.upstream.allowed_ips`.